**Paying for a request doesn't extend ZDR, BAA, CMEK, or an IP allowlist to it**

A customer's Claude organization may have an IP allowlist, customer-managed encryption keys (CMEK), a business associate agreement (BAA), or zero data retention (ZDR). None of these covers the Claude API requests that another company's app sends and charges to that customer, because such requests still run in the organization that owns the app. The billing arrangement in question is Linked billing, offered in beta through Claude Platform OAuth.